**Q: Which six sections make up the "foundation" in the clinical-trial-protocol skill?**

The example completion summary for Step 2 of the clinical-trial-protocol skill in the anthropics/healthcare repository lists them after the title page:

```
Sections Completed (1-6):
  ✓ Section 1: Statement of Compliance
  ✓ Section 2: Protocol Summary (Synopsis, Schema, SoA)
  ✓ Section 3: Introduction (Rationale, Background, Risk/Benefit)
  ✓ Section 4: Objectives and Endpoints
  ✓ Section 5: Study Design
  ✓ Section 6: Study Population (Inclusion/Exclusion Criteria)
```

"SoA" in Section 2 stands for the Schedule of Activities. In that example, compliance opens the document, the summary and introduction follow, objectives and endpoints come fourth, study design fifth, and the study population with its inclusion and exclusion criteria closes the foundation.